`end_turn`, `stop_sequence` and `max_tokens` appear in the `stop_reason` field of Claude API responses, which tells the caller why generation stopped. With `end_turn`, Claude finished its response naturally. With `stop_sequence`, the output ran into a custom stop sequence. With `max_tokens`, the reply reached the limit given in the request's `max_tokens` parameter, and the remedy is to increase that limit or to use streaming.

```python
if response.stop_reason == "max_tokens":
    print("Limit hit: increase max_tokens or use streaming")
```

The check above uses the Python SDK.